# Worked example: bringing Claude Code and Cowork sessions into a security platform

A company has a parent Claude Enterprise organization with two organizations linked to it. Staff use Claude Code and Cowork, and the security team wants that activity in a tool outside Claude. The Claude Compliance API is the route, because security vendors build their Claude integrations on it.

**1. Confirm the data is there.** For Claude Enterprise, the API offers session content from Cowork through Claude, Claude Desktop and Claude Mobile, and from Claude Code through the CLI and Claude Desktop. Session content includes prompts and responses, tool call content, and skills and artifacts content captured as transcript text.

**2. Pick a platform.** The team compares two. Above Security takes claude.ai chats along with Claude Code, Cowork and remote Cowork sessions into an insider risk platform, operating read-only and in a privacy-preserving way. Artemis Security ingests Compliance API data to detect and investigate malicious behavior, correlating Claude activity with the rest of the environment. The team's questions are about how people use Claude, so it selects Above Security.

**3. Enable the API.** A Primary Owner has to turn the Compliance API on. Since these organizations are linked to a parent, the request goes to the parent organization's Primary Owner. Once enabled there, the setting applies to both linked organizations.

**4. Create an access key.** The parent's Primary Owner creates a key covering every linked organization.

**5. Connect the instance.** The team follows the Above Security setup guide to link its Claude Enterprise instance to the platform.

Steps 3 and 4 make up the first half of Claude Enterprise setup, and step 5 is the second half.